# Troubleshooting: `/design-sync` does not publish an artifact

**Symptoms.** You run `/design-sync` in Claude Code to publish a React design system to claude.ai as a Design System artifact, and one of three things happens: it reports that it can't publish, it offers only to build locally, or it finishes by saying it can't reach standalone projects.

**Cause.** A requirement is missing. Several common ones are covered below.

**Claude Code version.** You need v2.1.334 or later. Versions from v2.1.329 also work, but only with feature-flag fetching on.

**Telemetry or feature flags turned off.** If `DISABLE_TELEMETRY`, `DO_NOT_TRACK`, or `CLAUDE_CODE_DISABLE_FEATURE_FLAGS` is set, you can leave it set on v2.1.334 or later, so update if you are on an earlier version. Publishing with one of these set has a further condition: `ANTHROPIC_BASE_URL` must be unset or point at `api.anthropic.com`.

**Session type.** Cloud sessions and `claude remote-control` sessions are unable to sync to an artifact. Move to a local session, and make sure artifacts are available there for your plan and sign-in.

**Access to the target artifact.** When the destination already exists, you have to own it or be one of its editors. A public link on the artifact also blocks the sync. The artifact's owner can add you as an editor or remove the public link.

If these all pass, check the remaining requirements: the **Design systems** organization setting for a first artifact on Team or Enterprise, and the size limits on published files.

**After the fix.** Start a new Claude Code session, then run `/design-sync` again.